**Select the bucket while the workspace is being created**

Creating a fresh workspace, and picking both the **Enterprise Frontier Safeguards** card and your Google Cloud Storage bucket during creation, is the Claude Console route for one group of customers. They also need a conversation with their Anthropic account team before any selection or Admin API attach, since Anthropic-managed storage might receive their Sealed Safety Data in the beginning. The group is organizations on Claude Models on Google Cloud (Anthropic managed) that have a Legacy Zero Data Retention (ZDR) arrangement. Enterprise Frontier Safeguards is in beta.